**Agent SDK Workshop: repository layout**

The `anthropics/agent-sdk-workshop` repository, home of the Agent SDK Workshop for the Claude Agent SDK for Python, is organized into four directories:

- `01-guided-demo/` holds one agent that is run in four stages.
- `02-breakouts/` is where a participant picks a use case and assembles an agent from pre-built tools and sub-agents.
- `extend/` contains recipes for adding your own tools, sub-agents and breakouts.
- `docs/` contains the cheat sheet, FAQ and troubleshooting material.